**Q: I assumed signature strength only matters on the server certificate. Can the root for my Claude Enterprise MCP tunnel be signed with something weaker than SHA-256?**

No. The signature requirement is the same on both certificates: SHA-256 or stronger. It applies to the certificate authority (CA) certificate that you bring to an MCP tunnel in Claude Enterprise, even though that certificate is a self-signed root, and it applies to a server certificate that you issue from the CA.

On the CA, the rule holds whichever certificate option you picked, **Your own CA** or **Your own server certificate**. Check the signature algorithm on the root, and check it on the server certificate as well if you issue that certificate yourself.